**My understanding is that with MCP tunnels on Claude Enterprise, our own infra people host the tunnel piece, and regular users just see the servers as connectors. Correct?**

Yes, that is how the roles divide. An MCP tunnel links Claude to MCP servers in an organization's private network. According to Anthropic, the organization's infrastructure team runs the tunnel software, and it runs inside the organization's own network. Members of the organization then use those private MCP servers as custom connectors in Claude. The arrangement needs no inbound firewall ports to be opened. An organization contacts its Anthropic account team to get access, and HIPAA-ready organizations cannot use tunnels.